A maintainer merging fresh generator output into anthropic-sdk-ruby hits conflict markers in the file that loads everything else. That file, `lib/anthropic.rb`, is one explicit `require_relative` list, and it holds both generated entries and hand-written ones. New generator output is git-merged with custom changes in this repository, so a collision shows up as an ordinary merge conflict.

The repository's CLAUDE.md gives a procedure for a codegen sync that conflicts in this file. He keeps every hand-written `require_relative`. He takes the generated side as it is, which means accepting its removals as well as its additions. Then he checks that the library still loads:

```
bundle exec ruby -e 'require "./lib/anthropic"'
```